**`settings` input of the Claude Code GitHub Action**

`settings` is an optional input of the Claude Code GitHub Action that provides Claude Code settings for the run. It accepts two forms: a JSON string, or a path to a settings JSON file. This step uses the path form with a placeholder location:

```yaml
- uses: anthropics/claude-code-action@v1
  with:
    anthropic_api_key: ${{ secrets.ANTHROPIC_API_KEY }}
    settings: "/path/to/settings.json"
```

One use is pre-approving built-in tools by adding a `permissions.allow` rule.